To avoid receiving a one-size-fits-all planning form from Claude, a nonprofit shows Claude its actual processes at the time of the request. In Claude.ai that means uploading files, such as a PDF of the volunteer intake form or a PDF on how the monthly donor report gets made. Supplying these documents is the "Give Claude context" step of Claude Academy's workflow improvement planner use case.